**Q: For the Word version in `k12-lesson-differentiation`, I believe side-by-side tier content should be one table with a column per tier, and headings should be real heading blocks. Do I have that right?**

A: You do. On the Word path, where documents are rendered from `differentiation.json`, parallel tier content goes in one `table` block. Rows are phases or features, columns are tiers, and each cell holds about 25 words or fewer. Section titles are heading blocks, `h2` or `h3`, rather than bold paragraphs. When a scaffold prompt (a support placed before a task) has a short student-friendly subheading, that subheading is an `h3` on its own line, for example:

```json
{"type": "h3", "text": "Before Task 1"}
```